**Worked example: forking a subagent partway through a Claude Code session**

Suppose a developer has spent a long interactive session in Claude Code talking through a bug. Over many turns, they have described the symptoms, ruled out two causes and settled on a likely fix. One piece of the work is now handed to a subagent, meaning an additional agent spawned from the session.

**Step 1: the subagent is started as a fork.** The Agent tool call carries this input:

```
subagent_type: "fork"
```

No switch had to be flipped beforehand, because Claude Code has subagent forking turned on by default.

**Step 2: the fork starts informed.** A subagent launched with that type receives the whole conversation together with its prompt cache. The symptoms, the two discarded causes and the chosen fix are all known to it from the beginning. Had it started from a blank context instead, none of that earlier discussion would have been there.

**Step 3: the developer carries on.** This session is interactive, and the spawned agent is not a teammate. Under those two conditions, Claude Code runs agent spawns in the background by default. The developer can therefore continue with other work in the session while the subagent proceeds.

Two defaults are at work in the example, and they have different scopes. The forking default concerns what a fork inherits. The background default concerns how a spawn runs, and it covers agent spawns in interactive sessions other than teammates.